Suppose a teammate in a Claude Code agent team should not stop until the build has produced `./dist/output.js`. A short shell test handles this: a missing file triggers exit code 2, which delivers the stderr text to the teammate and keeps it working, while a present file leads to exit code 0.

```bash
if [ ! -f "./dist/output.js" ]; then echo "Build artifact missing. Run the build before stopping." >&2; exit 2; fi; exit 0
```

The event to register this script on is `TeammateIdle`, the hook that fires when a teammate is about to go idle after finishing its turn.